**Why domain claiming comes last in Claude Enterprise setup**

Claude Enterprise has six prerequisites to confirm before an administrator chooses a group structure, and four of them are must-dos: at least two members holding the Owner role, an identity provider connection with single sign-on (SSO) enforced, a provisioning app in the identity provider, and a verified, claimed domain. Domain claiming is the last of these four.

Verifying and claiming are separate steps. Verification proves that the company owns its email domain. Claiming routes everyone who signs in with an address on that domain into the company's Claude organization, including employees who had already created personal Claude accounts with a work email.

The ordering follows from that effect. Once an account moves, its holder needs a way to sign in to the organization, and the earlier groundwork supplies it. Four conditions therefore have to hold before claiming is switched on:

1. The domain is verified.
2. Organization creation on the domain is restricted.
3. SSO is enforced. A configured but unenforced SSO setup does not meet this condition.
4. Provisioning, by JIT or SCIM, is live.

Initiating the claim starts a clock. Members who already hold a personal account on the domain receive a 30-day migration window, counted from the moment the administrator initiates the claim. Within it, each person decides whether to carry their existing conversations and projects into a new account in the organization or to begin with a fresh one. A member who has made no choice when the 30 days end is given a fresh account by default.